**I assumed redaction only blanks the body, so I planned to match redacted snapshots by their hash and path. Will that work?**

No, because those fields are cleared too. In Claude Managed Agents (beta), a memory version is the snapshot recorded when a memory in a memory store changes. Redacting one with RedactMemoryVersion wipes four fields:

- `content`, the memory's text
- `content_sha256`, its hash
- `content_size_bytes`, its size
- `path`, its location in the store

A redacted version therefore can't tell you what the memory said, how large it was or where it lived, and there is no hash left to compare. The actor and timestamps remain. The operation is a `POST` to `/v1/memory_stores/{memory_store_id}/memory_versions/{version_id}/redact`, sent with the `agent-memory-2026-07-22` beta header.